**The example-run README on rep counts**

The README of the recorded support-desk run in Anthropic's `anthropics/single-agent-loop-kit` lists the rep count among that run's limits. A rep is one repeat of an eval task, and the 2026-10-08 run used two per variant. In the README's words, "Two reps is thin. One flip moves a task by half." Its advice is to use three or more reps when a decision rests on a single task.